**Q: The operator of our self-hosted Claude Managed Agents deployment says that all their grant tests passed against my authorization server. So validation is fully proven, right?**

Only two checks are covered. The operator's tests of workload authorization grants, the JWTs that the deployment trades for MCP server access tokens, try your `agent_id` check and your `scope` check. They expect the errors `invalid_grant` and `invalid_scope`.

The other checks, including `typ`, `aud`, `exp`, `jti`, and `resource`, go untested, so confirm them in your configuration. Signature handling has its own requirement: a self-signed grant or a self-signed client assertion must fail on its signature. Look at the rejection reason, not just the rejection.